**Valid advisors for `claude-opus-4-6`?**

*Executor is Opus 4.6. Claude API advisor tool. Does the advisor have to be an Opus too?*

No. With the advisor tool (beta), where the request's `model` is the executor and the tool definition's `model` is the advisor it consults for planning, `claude-opus-4-6` accepts sixteen advisors across five families.

The Opus options are `claude-opus-5-6`, `claude-opus-5-5`, `claude-opus-5`, `claude-opus-4-8`, `claude-opus-4-7` and `claude-opus-4-6` itself. From Mythos and Fable you can choose `claude-mythos-5-2`, `claude-fable-5-2`, `claude-mythos-5-1`, `claude-fable-5-1`, `claude-mythos-5` or `claude-fable-5`. Three Sonnet models work: `claude-sonnet-5-6`, `claude-sonnet-5-5` and `claude-sonnet-5`. The last is `claude-haiku-5-5`.

`claude-sonnet-4-6` is not on the list, so pairing it with an Opus 4.6 executor returns `400 invalid_request_error`.